A game studio's TypeScript assistant bakes level lighting, a job of several minutes, and keeps chatting with artists during the bake. The studio is adopting a beta API feature and needs to know which type annotations to update.

The assistant relies on async tools on the Claude Messages API: a first `tool_result` with `status: "running"`, a later one with the outcome, and the wait tool in `tools`. Once the request moves to `client.beta.messages.create` with the beta feature's header, the TypeScript SDK types come from `Anthropic.Beta`:

- Tools: `Anthropic.Beta.BetaToolUnion`
- Messages: `Anthropic.Beta.BetaMessageParam`
- Tool results: `Anthropic.Beta.BetaToolResultBlockParam`
- Response content: `Anthropic.Beta.BetaContentBlock`

These types include `status` and the wait tool, so the values stay the same:

```typescript
const tools: Anthropic.Beta.BetaToolUnion[] = [
  { type: "wait_20261101", name: "wait", max_wait_seconds: 600 },
];
```

Apart from the `create` call and these names, the program is unchanged.